**Q: Can someone show me a plain curl command for downloading an eligibility list file straight from the Claude API?**

Send a GET request to the Download Eligibility List endpoint on `api.anthropic.com`:

```bash
curl https://api.anthropic.com/v1/user_profiles/eligibility_lists/$ELIGIBILITY_LIST_ID/content \
    -H 'anthropic-version: 2026-10-21' \
    -H 'anthropic-beta: platform-efs-attestation-2026-11-05' \
    -H "Authorization: Bearer $ANTHROPIC_API_KEY"
```

Set `ELIGIBILITY_LIST_ID` to the `elst_...` ID of the version whose file you want. The API key travels as a bearer token in the `Authorization` header. The `anthropic-beta` line is mandatory because the endpoint is in beta, and only platforms that Anthropic has approved for this can call it. Once you have the file, compare its length and SHA-256 with the version's `file.size_bytes` and `file.sha256`, and download again if either differs.